**Q: Can wording alone make an ordinary Claude agent task finish sooner? I found a published result and want to promise my team the same number.**

Two prompt changes aim at the typical task and not only the slowest ones: telling Claude that time matters, and showing it the elapsed time. Hold off on the promise, though. The effect documented in Claude Platform's cost optimization guidance was measured with a particular placement, and its figures don't carry over if your placement differs. Time the change on your own workload, and run your eval too, since pressure to finish can cost quality. Append the clock after the newest user message instead of rewriting earlier content, so the cached prefix still matches.